More resilient connections, better retry semantics and improved stream management all help long-running Model Context Protocol (MCP) requests scale and stay reliable. They do not, by themselves, cover the use cases that tasks were created for, such as checking status and fetching a result later. SEP-1686, the tasks proposal created 2025-10-20 and preserved as a historical record, reached this conclusion when it weighed a purely transport-layer solution. The sHTTP-focused proposals it named were #1335, #1442 and #1597.